**Decision guide: reading the end of a turn in Claude Managed Agents**

When a Claude Managed Agents session goes idle, your application has to work out whether the turn was refused, meaning that a safety classifier declined it. The table covers the combinations of the two fields involved.

| `stop_reason.type` | `stop_details` | Verdict |
| --- | --- | --- |
| `refusal` | `type` is `refusal` | Refused |
| `refusal` | `null` | Refused |
| Another value | `type` is `refusal` | Refused |
| Another value | `null` | Not refused |

The rule behind the table is that one `refusal` in either `stop_reason.type` or `stop_details.type` is enough. Turns that weren't refused always have `stop_details` set to `null`. The reverse doesn't follow: a `null` there isn't proof of a clean turn until you have also read `stop_reason.type`.

Once the verdict is "refused", two questions shape the next step.

**Does the session use async tools?** If it does, the refusal might be one you have already handled, because later idle events can repeat it. Consult the script and thread rules for async tools before you treat it as fresh.

**Are you running self-hosted Claude Managed Agents?** If so, your server can request a fallback model for you. A fallback model is another model that takes over a refused request. The Model fallback guide explains how this works on self-hosted deployments.